Switching the Claude sidebar in Docs, Sheets, or Slides to "Accept all edits," the mode that lets ordinary content changes through unprompted, does not silence every prompt. Adding a link, pulling in an image from a web address, or taking away a person's access still halts Claude until the user approves, and no "always allow" choice exists to skip the question later. In the Claude for Google Workspace beta, such prompts carry the label "Security review."